**Q: New to TRES here. If I upload a Transaction Ledger export, what will the report analyzer skill check?**

Transaction Ledger is one of three reports that tres-report-analyzer, a skill in the TRES Finance plugin for Claude Code, groups as transaction reports; the other two are Realized Gains & Losses and Cost Breakdown. For this group the skill looks at the total transaction count and the date range covered, the largest transactions by fiat value, and total realized gains or losses where that applies. It also produces a classification breakdown, meaning how many transactions there are of each type, and checks whether any transactions are unclassified.